`to.model` on the last `fallback` block identifies the answering model after a refusal partway through a Claude API stream that uses server-side fallback, the beta that retries refusals on another model. The `fallback_message` entry in the final `message_delta` is the other place to read it. `message_start` is the wrong place, since in this case it names the requested model. Three usage fields are taken from `message_start` and therefore describe the attempt that opened the stream: `usage.service_tier`, `usage.inference_geo` and `usage.speed`.